An engineer at a museum ticketing vendor has booked an afternoon to connect Keycloak to the company's self-hosted Claude Managed Agents deployment. She wants everything gathered first so that she isn't chasing colleagues halfway through.

Four things must be ready before Keycloak is configured as the authorization server for the deployment's signed workload authorization grants:

- Keycloak reachable at an `https` URL with no redirect.
- Clocks on Keycloak and on the deployment's servers that are less than 30 seconds apart.
- The deployment's issuer URL and its key set file.
- The MCP server's exact URL and scope names.

The clock condition is worth confirming early. When a call that must work gets an `answer` of `invalid_client` or `invalid_grant` in the session's deployment log, the clocks can be the cause.